**Credits, argument types and environment variables as error causes**

Several causes are worth ruling out when the TypeScript Model Context Protocol (MCP) client of the "Build an MCP client" tutorial reports an error. Insufficient credits for the Anthropic API are the thing to check after a `BadRequestError`. Tool arguments of the wrong type correspond to `TypeError`. A key absent from both `.env` and the environment produces `No ANTHROPIC_API_KEY found`. Environment variables that a tool requires but that were never set are what to look for behind `Tool execution failed`.